Partway through a deployment, an on-call engineer tells a release-automation agent to hold the rollout. The application inserts the bare note "Hold at 10 percent, passing to Priya" as a system message directly after the latest tool results. The agent, built on Claude Opus 5.6 with the Messages API, carries on as though nothing was said.

Placement is the cause. When a system message comes right after tool results, Claude Opus 5.6 might ignore text in it such as a decision or a handoff note. The remedy is to open the message with a line that introduces what follows, and only then give the text:

```text
The on-call engineer has made a decision about this rollout:
Hold at 10 percent, passing to Priya.
```

The developer should add such an opening line wherever the application injects decisions or handoff notes at that point in a conversation.